The Baremetrics plugin for Claude, which offers read-only access to Baremetrics SaaS analytics, provides 17 tools. They are `get_account`, `list_sources`, `get_metrics_summary`, `get_metric`, `get_metric_customers`, `get_metric_plans`, `get_cohorts`, `list_customers`, `get_customer`, `list_customer_events`, `list_subscriptions`, `get_subscription`, `list_plans`, `get_plan`, `list_charges`, `get_charge`, and `list_events`. Every tool name begins with either `get_` or `list_`.